The Granted plugin for Claude covers past federal awards in addition to grant opportunities. As its Claude marketplace listing describes it, a user can analyze 7 million federal award records. The stated aim of that analysis, in the listing's words, is "to see who's actually winning." One of the plugin's listed tools is named `get_past_winners`.